As AI agents become primary consumers of APIs alongside human developers, one response to manual API work would be to attach AI to individual tasks. Another is an AI-native experience that holds the full context of a developer's workflow and can act across a whole platform. Anthropic's customer case study reports that the second approach was the aim of Postman, which did not want to bolt AI onto separate tasks.